Step 1 of Sign in with Claude (Claude Platform, beta) hands the user over to Claude. In response to a click on the Claude sign-in button, the back end replies with a 302 redirect to the authorization endpoint, `https://auth.claude.com/oauth/authorize`. On that page the user signs in to Claude and approves the app. For an app that waits for the result, such as a desktop, mobile or CLI app, the sign-in must finish on the device running it, or someone else can be signed in as the user.